**Chrome integration in Claude Code is off by default anyway, so setting `claudeInChromeDefaultEnabled` to `false` does nothing, correct?**

Not quite. Both states start interactive CLI sessions with Chrome integration off, but they differ in one way. When the key is unset, Claude Code can still offer to set up Chrome integration. When it is `false`, Claude Code stops making that offer. To silence it, save this in `~/.claude.json`:

```json
{
  "claudeInChromeDefaultEnabled": false
}
```

A `false` value doesn't lock you out of the browser. Passing `--chrome` still turns Chrome integration on for one interactive session.